Own value first, caller's second, coordinator's third: that order decides two web tool settings in a multiagent Claude Managed Agents session. A roster agent that sets its own search time zone keeps that location, whatever the coordinator configured, with no merging of the kind applied to `allowed_domains` and `blocked_domains`. An agent that sets nothing inherits from its caller, and failing that from the coordinator. A `{"type": "self"}` roster entry takes the coordinator's values. The two settings are `user_location` and `max_content_tokens`.